The `text` source is the inline form of a plain text document for Claude API citations; the alternative is referencing an uploaded file by `file_id`. In the inline `document` block, `source` has `type` set to `text`, `media_type` set to `text/plain`, and the content in `data`. The block in JSON:

```json
{
  "type": "document",
  "source": {
    "type": "text",
    "media_type": "text/plain",
    "data": "Plain text content..."
  },
  "title": "Document Title",
  "context": "Context about the document that will not be cited from",
  "citations": { "enabled": true }
}
```